**Q: New to this setup. What happens when an alert lands in our channel and nobody tags Claude?**

A: The claude-tag-oncall plugin for @Claude Tag in Slack has Claude pick up alerts without being asked. It first judges whether the post is an alert or incident rather than ordinary chat, and leaves ordinary chat alone. For an alert, it dedups against a recent thread for the same alert, routing re-notifications and twin alerts off the same event to the live thread with a one-line pointer. It notes flapping alerts without chasing them and stands down if humans are already on it. Otherwise it runs the first pass. A team that wants a channel or alert left alone says so, and the exception is recorded in the oncall memory, the shared notes every channel reuses.